Dateless model IDs, such as `claude-sonnet-5-6`, have been the Claude naming form since the 4.6 generation. Each one refers to a pinned snapshot, as every Claude model ID does, and the model's Claude API alias is the same string. The alias works differently only for models older than the 4.6 generation, where it is a convenience pointer that resolves to a dated ID.